**Seventeen separately named desktop tools from a single entry**

Seventeen actions, from capturing the display to pressing keys, each reach your application under their own tool name. To learn what Claude wants done, read `name` on the `tool_use` block; inside `input` you find nothing but the parameters of that one action, with no `action` field beside them. Every such block also includes `"toolset_name": "computer"`. These individually named actions are called member tools, and together they make up `computer_toolset_20260801`, the computer use toolset on the Claude API.

```json
{
  "type": "tool_use",
  "id": "toolu_01Ekh3vqB6yTs2mNc4Rw8pLd",
  "name": "cursor_position",
  "toolset_name": "computer",
  "input": {}
}
```